Tomás, a data engineer, set his personal Claude Code settings to let in messages from his other sessions, yet they are being discarded. He later learns that his IT team deployed a value of its own.

The key involved is `crossSessionInbound`, which tells a session to `accept`, `hold`, or `refuse` incoming messages such as a `SendMessage` from another session. Claude Code looks at managed settings first, the `--settings` flag second, and user settings (`~/.claude/settings.json`) third, and it applies the first value it finds. A managed `refuse` is therefore found before Tomás's `accept`, and passing `--settings` would not help either. The change has to come from the administrator.

If none of those three sources had set the key, a `hold` or `refuse` in the project's files would take the place of the default, in which Claude Code decides per message.